Hours, instead of days, weeks or months, is how long it now takes to create and test a fix for an email detection failure at one anti-phishing company, and daily releases carry the fixes into production. Anthropic's case study attributes this to the self-healing loop that Doppel built, in which Claude works out why a detection failed and suggests a change.